# Code review: tool permissions in a Claude Code skill

A teammate submitted this SKILL.md frontmatter, the YAML metadata of an Agent Skill, with the note: "Made the skill read-only by listing the tools it can use."

```yaml
---
name: codebase-onboarding
description: Helps new developers understand the system works.
allowed-tools: Read, Grep, Glob, Bash
model: sonnet
---
```

**Comment 1: this is not read-only.** `allowed-tools` is a pre-approval list. While the skill is active, Claude can use Read, Grep, Glob and Bash without a permission prompt, and it keeps access to every other tool. Should the skill's instructions lead Claude to edit or write a file, that call goes through your normal permission settings like any other tool call.

**Comment 2: removing tools takes a different field.** Claude Code has a separate frontmatter field, `disallowed-tools`, which removes the tools you list from the set Claude can use while the skill is active. That is the field to add if the aim is to take tools away.

**Comment 3: bare `Bash` is broad.** Listed on its own, `Bash` pre-approves shell commands in general. Reserve that for skills you trust, or narrow it to a pattern. If the only shell command this skill needs is a look at the repository's status, write:

```yaml
allowed-tools: Read, Grep, Glob, Bash(git status *)
```

**Comment 4: the grant is short-lived.** Pre-approval covers the rest of the turn that invoked the skill and clears when the user sends the next message. A follow-up question does not inherit it.

**Verdict.** Keeping Read, Grep and Glob is reasonable if the skill relies on them every time it runs, since that spares the developer from approving each call by hand. Please narrow `Bash` and correct the note before merging.